The parks department expects a tree-planting plan this afternoon. An agent has saved it as a text document alongside an image of the map, but the developer's request for the session's files returns an error.

Claude Managed Agents (beta) has a fallback for times when filtering the file list by `scope_id` is unavailable, whether because the endpoint errors or because the SDK is older than `@anthropic-ai/sdk` 0.88.0 or `anthropic` (Python) 0.92.0. Send the session a follow-up `user.message` event asking the agent to `read` each file under `/mnt/session/outputs/` and return the contents. The file bodies stream back as `agent.message` text.

This recovers the written plan but not the map image, since it works for text files only. It also costs output tokens. Use it to get unblocked, and keep session-scoped `files.list` with `files.download` as the primary route.